**Why a look-back request needs a timeframe or topic**

Someone who wants Claude to recover an earlier discussion in a Slack channel should say roughly when it happened or what it was about. The reason is that full-text search across previous sessions isn't available to Claude. What it can do is produce a list of the channel's earlier sessions and read the transcripts of them. Reading past sessions in this way is one of the means by which Claude Tag memory draws on a channel's history.